Binder Gauntlet, a skill in the anthropics/life-sciences repository, limits its immunogenicity check to the computable part only. The check depends on having an HLA class II binding predictor such as NetMHCIIpan, IEDB consensus or MixMHC2pred installed, and licensed where required. With one available, Claude scans 15-mers (15-residue peptides) of the designed binder against a reference DRB1 panel. Without one, Claude lists immunogenicity under "not checked".